Marguerite directs a small historical society and has asked Claude to learn how the society writes. She wonders how she will know whether Claude got the tone right before it shapes months of letters.

The check is built into the `/org-voice-guide` skill in Claude for Nonprofits, used in Claude Cowork. The skill creates a voice guide, a written account of the organization's style, and Claude writes a short sample in that voice. The guide is saved once Marguerite confirms that the sample sounds right. She should read the sample out loud, and if a part sounds unlike the society, tell Claude which part and give feedback before approving. Afterward, Claude offers to share the finished guide with her team and add it to the map of where records are kept, so the plugin's other skills can use the voice in future drafts.